# Timeline of an AI Companion toggle request in the Zoom Windows Meeting SDK

A non-host user who wants all of Zoom's AI Companion meeting features switched on or off asks the host. The stages below follow the examples in the partner-built Zoom plugin of Anthropic's knowledge-work-plugins repository.

**Setup.** The app writes a class implementing `IMeetingAICompanionCtrlEvent`, the interface for controller-level events, and registers an instance on `aiCtrl`, its `IMeetingAICompanionController`:

```cpp
AICompanionCtrlEventHandler ctrlHandler;
aiCtrl->SetEvent(&ctrlHandler);
```

The plugin's class overrides five callbacks. Two concern requests (`onAICompanionFeatureSwitchRequested` and `onAICompanionFeatureSwitchRequestResponse`), and the other three are `onAICompanionFeatureTurnOffByParticipant`, `onAICompanionFeatureCanNotBeTurnedOff` and `onHostUnsupportedStopNotesRequest`.

**The request goes out.** To ask for shutdown, the non-host's app checks `CanRequestTurnoffAllAICompanions()` and calls `RequestTurnoffAllAICompanions()`. To ask for activation, it checks `CanRequestTurnOnAllAICompanions()` and calls `RequestTurnOnAllAICompanions()`.

**The request is answered.** When a user has requested a toggle, `onAICompanionFeatureSwitchRequested` fires with an `IAICompanionFeatureSwitchHandler*`. That handler identifies who asked and in which direction, and it accepts either an agreement or a refusal.

```cpp
if (handler) {
    unsigned int requesterId = handler->GetRequestUserID();
    bool isTurningOn = handler->IsTurnOn();

    bool deleteAssets = false;
    handler->Agree(deleteAssets);
    // or handler->Decline();
}
```

**The outcome comes back.** The response to an app's own request arrives in a callback with three bools. Approval means that the request did not time out and was agreed to.

```cpp
void onAICompanionFeatureSwitchRequestResponse(
    bool bTimeout, bool bAgree, bool bTurnOn) override
{
    if (!bTimeout && bAgree) {
        // Request approved
    }
}
```